`OTEL_METRIC_EXPORT_INTERVAL` and `OTEL_LOGS_EXPORT_INTERVAL` control how often Claude Code exports its OpenTelemetry data. Both are in milliseconds. The metrics interval defaults to 60000 ms and the logs interval defaults to 5000 ms. Reducing them is meant for debugging, and they should be reset for production use.

```bash
export OTEL_METRIC_EXPORT_INTERVAL=10000  # 10 seconds (default: 60000ms)
export OTEL_LOGS_EXPORT_INTERVAL=5000     # 5 seconds (default: 5000ms)
```